Message Batches API limits on the Claude API come down to three numbers. One batch of asynchronously processed Messages API requests holds up to 100,000 requests, and its size can reach up to 256 MB. The third number is 29 days, the period during which the batch's results stay available. That period starts when the batch is created, not when its processing finishes.